Chiara is assembling a small catalog of add-ons in a folder on her laptop. She pointed Claude Code at it by typing `tools/my-marketplace`, and Claude Code treated that as a GitHub repository instead of her folder.

Claude Code does accept a local plugin marketplace, but the path has to look like a path. A bare `name/name` is read as a GitHub repository, so a relative path must start with `./` or `../`. An absolute path also works. The path can lead to a directory that holds `.claude-plugin/marketplace.json`, or to the JSON file itself.

From the folder that contains her marketplace directory, the command is:

```text
/plugin marketplace add ./my-marketplace
```

From one level higher, Chiara's original attempt becomes `/plugin marketplace add ./tools/my-marketplace`, with the leading `./` marking it as local.